**Decision Guide: Matching a Keyword Task to Keyword Research by Markifact**

Keyword Research by Markifact is a Claude marketplace plugin for researching keywords in Claude. It runs on Markifact's Keyword Research MCP, where MCP means Model Context Protocol, the connection through which Claude reaches the tool. The entries below pair common needs with what the plugin's listing says the MCP does.

- **You need numbers for a keyword.** The MCP pulls search volume, CPC (cost per click) and difficulty.
- **You want to know the purpose behind a search term.** Intent is among the data that it pulls.
- **You want more terms to consider.** Keyword ideas are retrieved alongside the metrics.
- **You care which provider supplies the data.** Search volume, CPC, difficulty, intent and keyword ideas come from Google Ads Keyword Planner, Microsoft Ads, Semrush, Ahrefs or DataForSEO.
- **You want trend information.** The MCP adds Google Trends.
- **You want to see what a search currently returns.** Live search results are added too.
- **You are examining competitors.** The MCP finds the keywords that competitors rank on as well as those they bid on.

A single project can touch several entries. Someone assessing a new topic, for example, could ask in Claude for keyword ideas and their search volume, check the topic in Google Trends, and then look at which keywords competitors bid on.